After his second weekly review, a privacy program manager notices that last month's vendor reviews were not examined again and wonders how the tool knew to skip them. The `policy-monitor` skill, part of the privacy-legal plugin in Anthropic's claude-for-legal repository, keeps a date for this purpose. Its sweep is the mode that scans the team's outputs folder for places where practice has moved away from the privacy policy. Whenever the sweep runs, it updates the **Last policy sweep** entry under the `## Outputs` heading of the plugin's configuration file:

```
~/.claude/plugins/config/claude-for-legal/privacy-legal/CLAUDE.md
```

The next sweep reads that date at the start and looks only at files that are new since then. The manager can open the same file to see when the most recent sweep took place.